A grant-finding assistant for small charities lets a caseworker revoke the "submit application" tool at any moment. One click lands while Claude Opus 5.6 is paused: the last `assistant` turn in the Messages API conversation ends in a server tool result. The removal is refused, although a plain note sent at the same spot worked yesterday.

Both outcomes match the rules for mid-conversation system messages. Directly after a paused turn, a `role: "system"` message may contain `text` blocks. It may not contain `tool_addition` or `tool_removal` blocks, the beta mechanism for changing available tools without editing the `tools` array. The app should resume the paused turn first and then send the `tool_removal` block in the next `system` message, following the usual placement rules. If the caseworker's intent needs to reach Claude sooner, a text-only system message is accepted right after the pause.